A forecast can say in its text that a promotion's lift "could be ~3×" and still put the plain baseline mean, with no lift applied, in the `forecast_qty` field. The description and the returned quantity then disagree. The remedy is to anchor the number itself and not only the narrative around it. This mismatch is what the `forecasting` skill in the StockPilot workshop (anthropics/cwc-workshops) labels the failure mode to avoid when handling promos.